**Which endpoints cover someone using Claude inside an add-in?**

*It isn't a terminal session and it isn't a chat in claude.ai, so I don't know where the Compliance API files it.*

Look in the local session endpoints. This family returns Cowork, Claude Code, and other sessions that users run on their machines or in Claude add-ins, provided they were signed in with their Claude Enterprise account. Authenticate with a Compliance Access Key that has `read:compliance_user_data`. Claude for Microsoft 365 coverage is stable, while the add-ins for Google Docs, Google Sheets, and Google Slides are in beta.

Read the result with its limit in mind: a local transcript shows what Claude was asked to do and what it returned. It is not an account of what occurred on the device.